### User profile writes and workspace admin in one service

*Our back-office service on Claude Platform on AWS writes user profiles and also administers workspaces. Both feel like admin work, so I assume CloudTrail groups them together. Which actions do I need?*

CloudTrail separates them. The user profile write routes are Data events (data-plane operations):

- `CreateUserProfile`: `POST /v1/user_profiles`
- `UpdateUserProfile`: `POST /v1/user_profiles/{id}`
- `CreateUserProfileEnrollmentUrl`: `POST /v1/user_profiles/{id}/enrollment_url`

The workspace routes are Management events (control-plane operations):

- `CreateWorkspace`: `POST /v1/organizations/workspaces`
- `ListWorkspaces`: `GET /v1/organizations/workspaces`
- `UpdateWorkspace`: `POST /v1/organizations/workspaces/{id}`

Every one of these IAM actions uses the `aws-external-anthropic` prefix. The enrollment URL route has its own action, so `UpdateUserProfile` doesn't authorize it.